**Input of the `Read` tool (Python Agent SDK)**

`Read` is the Claude Agent SDK tool that Claude uses to read a file. Its input in the Python SDK has three keys. `file_path` is the absolute path to the file. `offset` is optional and gives the line number where reading starts. `limit`, also optional, is the number of lines to read.

```python
{
    "file_path": str,
    "offset": int | None,
    "limit": int | None,
}
```